# The six gap types compared

In the regulatory-legal plugin of Anthropic's claude-for-legal repository, the gap-surfacer skill records policy gaps in `gap-tracker.yaml`. The `gap_type` field says what kind of item an entry is, and it affects how the `due` field should be read. That field can hold a regulation's effective date, an internal deadline or a comment deadline. Progress is kept separately in `status`, which takes `open`, `in-progress`, `closed` or `risk-accepted`.

| `gap_type` | Situation | Work implied | Typical reminder |
|---|---|---|---|
| `none` | Policy already covers the requirement | Logged for audit trail only | No auto-reminder |
| `partial` | Policy addresses the topic but not fully | Amendment | 30 days before due |
| `full` | Policy contradicts or silently omits the requirement | Rewrite or new section | 30 days before due |
| `new-policy` | No existing policy covers it | Draft a policy | 30 days before due |
| `watch` | Forward-looking item, no obligation today | Wait for the final rule | No auto-reminder |
| `comment-decision` | Team is deciding whether to file a comment | Decide before the comment deadline | 21 days before due |

A `watch` entry covers an ANPR (advance notice of proposed rulemaking), an RFI (request for information) or a proposed rule not yet final. Its `due` value is a revisit date, typically the expected date of the NPRM (notice of proposed rulemaking) or a one-year horizon, and the item is re-evaluated when an NPRM drops or that date arrives.

For `comment-decision`, used on an ANPR or NPRM, `due` is the comment deadline. The skill explains the 21-day cadence by noting that comment-drafting windows are short.

The value `none` should be rare. A tracker in which most entries are `none` suggests the policy diff is probably running against the wrong policy.